`record_key` identifies a pulse day record, the daily per-site row written by `morning-plant-pulse` in Anthropic's claude-for-manufacturing plugin. Its form is `<site>_<YYYY-MM-DD>`, and it is the `ArtifactData` document key in `pulse_days`. According to the contract, a second record with the same `record_key` cannot happen, because the write is a `set` by key. If a reader ever does see two, it reports both and uses neither.

```yaml
record_key: Fairview_2026-08-31
```